**Q: The YTD return in the S&P Global earnings-preview-beta report is measured from the first trading day in January, right?**

No, the base is the Dec 31 close. In the report template for the earnings-preview-beta skill, from the S&P Global plugin in the anthropics/financial-services repository, year-to-date return is the current price minus the Dec 31 closing price, divided by that same Dec 31 close:

```
(Current $XXX.XX - Dec 31 Close $XXX.XX) / Dec 31 Close $XXX.XX = X.X%
```

This formula sits in the Stock Performance group of the appendix, where both prices link to their own reference rows. The entry is labeled "S&P Capital IQ (calculated from daily prices)," and the value is shown as a signed percentage.